The chief of staff at a small fund is drafting a memo for the partners and needs a plain list of which chores an AI analysis product for investors could take over, from reviewing transaction files to tracking holdings.

Anthropic's case study on BlueFlame AI lists five things that BlueFlame's Claude-powered platform provides to customers:

- Automated processing of deal room documents
- Simultaneous comparison of hundreds of companies
- Portfolio-wide KPI extraction and analysis
- Generation of tailored investment insights
- Comprehensive due diligence automation

A KPI is a key performance indicator, and due diligence is the investigation carried out before an investment. The case study says the platform enables small teams to perform analysis that was previously impossible without large technical departments, which is the point most relevant to a fund with few staff.